Restaurant managers sometimes receive a staff rota with obvious gaps, and a better version turns up minutes later. The scheduling app's developer finds the cause: his code publishes the rota whenever any round of checking ends.

In Claude Managed Agents (beta, header `managed-agents-2026-04-01`), an outcome's grader scores each iteration against a rubric, and the session emits `span.outcome_evaluation_end`. The event's `result` field tells the app what happens next and takes one of five values: `satisfied`, `needs_revision`, `max_iterations_reached`, `failed` or `interrupted`.

The premature rotas came from `needs_revision`, after which the agent starts a new iteration cycle, so the app should keep waiting. With `satisfied`, the rota meets the rubric and the session transitions to `idle`, which is the case to publish on. The other three values do not report a pass and need branches of their own.